**What time of day does retention deletion happen?**

*On Claude Enterprise with 30-day retention, my last message was at 3PM UTC on March 1. Does the chat vanish at 3PM thirty days later?*

It won't follow the hour of your message. Under Claude Enterprise custom data retention, deletion occurs at midnight UTC on the scheduled day. With a 30-day retention period and a last message at 3PM UTC on March 1, the conversation is deleted at midnight UTC on March 31. The schedule uses UTC, so convert it if you work in another time zone. There is one exception to this timing: when an owner changes the retention settings, data outside the new period is deleted immediately upon saving.